The pptx skill in anthropics/skills, Anthropic's instructions for Claude on PowerPoint files, says to commit to a visual motif before starting a deck. A motif here means one distinctive element that is repeated, and the skill's examples are rounded image frames and icons in colored circles. The chosen element should carry across every slide. One choice is ruled out: a color bar or accent stripe must not serve as the motif.